**Filling a connector review sheet**

Columns for on/off state, restricted tools and who added each connector can all be filled from one Claude Enterprise endpoint, and Anthropic-added connectors get rows too. Members named there, as anywhere in the beta Connectors API (unavailable with HIPAA readiness enabled), come with user ID, name and email address. A column for custom role permissions needs `GET /v1/organizations/connectors/{connector_id}/rbac_roles` per connector. The list, read with a Compliance Access Key holding `read:compliance_org_data` while the Compliance API is on:

```bash
curl --fail-with-body -sS \
  "https://api.anthropic.com/v1/organizations/connectors" \
  -H "x-api-key: $ANTHROPIC_COMPLIANCE_ACCESS_KEY" \
  -H "anthropic-version: 2026-10-21" \
  -H "anthropic-beta: ce-connectors-2026-09-16"
```